**Can someone lay out my options for turning on prompt caching in the Claude API? I'd like the full menu before I pick one.**

There are two options, and both go through `client.messages.create` in the TypeScript SDK (`@anthropic-ai/sdk`).

Automatic caching is the recommended one. You add a single `cache_control: { type: "ephemeral" }` field at the top level of the request, and the API caches the last cacheable block for you.

Manual caching gives fine-grained control. You attach `cache_control` to the individual content blocks you choose, for example a text block inside a `system` array.

Start with automatic, and move to manual when you need to decide exactly which block carries the marker. Under either option, caching matches on the prefix, so a byte changed anywhere in the prefix invalidates everything after it.